**Q: Are all the Claude Haiku models before 5.5 gone? I have one script on Haiku 4.5 and a couple on 3.5 and 3.**

Only some of them are. Claude Haiku 4.5 is the previous-generation Haiku and is still served, under the model ID `claude-haiku-4-5`, so that script has a valid target. Claude Haiku 3.5 and Claude Haiku 3 are retired on the Claude API, as of Feb 19, 2026 and Apr 20, 2026 respectively. Move those scripts to the suggested replacement, Claude Haiku 5.5, whose ID is `claude-haiku-5-5`. Amazon Bedrock and Claude Models on Google Cloud (Google managed) follow their own retirement schedules.